An operations head is budgeting for a customer service agent. Her draft plan spends nearly everything before go-live and leaves one part-time person for afterward. She asks whether that split is sensible.

The Cresta team, which built the agent builder Conductor on the Claude Agent SDK, would reverse it. In their view, getting to production is the easy part. They put the initial build at only about 20% of the effort. The other 80% is the testing, optimization, and continuous improvement that follows. Their recommendation is to design tooling around the iteration loop rather than the launch.

Conductor reflects this: it turns requirements and edge cases captured during the build into tests in its evaluation module, and teams can then monitor must-work workflows as policies, connected systems, and conversation patterns change. Using Cresta's estimate, she would shift most of her planned effort to the period after launch.